No sandboxes should be running when a self-hosted Claude Managed Agents restore on Kubernetes reaches the point of renaming databases. Getting there takes three commands per environment, with `cma` replaced by the namespace of that environment:

```bash
kubectl -n cma scale deployment cma-dispatcher --replicas=0
kubectl -n cma wait --for=delete pod -l anthropic.com/role=dispatcher \
  --field-selector=status.phase=Running --timeout=2m
kubectl -n cma delete pod -l anthropic.com/role=sandbox
```

Pods labeled `anthropic.com/role=sandbox` are deleted last, once the component that manages them, the dispatcher (`cma-dispatcher`), has been stopped.